`primaryEmail` is the Google Workspace attribute that both SAML (used for single sign-on) and SCIM (used for auto-provisioning) must use when a Claude organization runs the two together. This is a critical requirement for Enterprise plans and eligible Console organizations, the ones where SCIM is available. For a person who has email aliases, the admin has to make sure the primary Google email matches the address that SCIM sends.